**I've spent a while tuning /start and /update in Claude Cowork and my team keeps asking "what did I miss" in standup. Can they use my versions?**

They can, because customized skills can be shared with teammates. Once you've tailored `/start` (the start-of-day briefing) and `/update` (the end-of-day wrap) from the Productivity plugin, they carry your channel list, your priority rules and your tone. Sharing them lets anyone on the team open and close the day with the same one-page rhythm, with the aim that nobody needs to ask what they missed when standup begins.